**I'm new to MCP, and I assumed each server wraps exactly one tool. So does `tools/list` just hand back a single tool description?**

No. A Model Context Protocol (MCP) server can expose several tools at the same time, and the `tools/list` response reflects that: it holds a `tools` array with one object of metadata per available tool. The array keeps the different functions clearly separated, so a calculator tool and a weather tool can sit side by side on one server.

The key fields in each tool object are:

- `name`, the unique identifier used to execute the tool
- `title`, a display name for people
- `description`, what the tool does and when to use it
- `inputSchema`, a JSON Schema for the input parameters